`cc-plugin-plugin-authoring` is one of the mods built into Claude Code. It gives Claude the `plugin-authoring` skill for writing mods, the plugins made of JavaScript or TypeScript event handlers that change how Claude Code looks and behaves. It is on unless Anthropic has turned installed mods off remotely, and you can disable it in `/plugin`.